Priya is building a coding assistant for her team. Her first version pasted every specialist playbook into the prompt, and the model had to wade through all of them on each request. What she wants is a short menu that the model can scan at the start of a session.

Agent Skills, the open standard built around `SKILL.md` files, handles this with a skill catalog. The catalog is tier 1 of progressive disclosure, the strategy of loading skill content in stages. For each skill her agent discovers, Priya lists its `name` and `description`, and optionally its `location`, which is the path to the skill's `SKILL.md` file. The full instructions stay out of the catalog. No single format is required: XML, JSON or a bulleted list all work, so she can choose whichever structure suits her stack.